**Decision guide: three expansion skills in the employment-legal plugin**

Three similarly named skills deal with international expansion in the `employment-legal` plugin of Anthropic's claude-for-legal repository on GitHub. The right one depends on whether the country is new and on what you are looking for.

**The country is new, with no tracker on file.** Use `expansion-kickoff`. It starts the project by collecting intake, framing the EOR (employer of record) vs. entity question, drafting cross-functional questions and raising country-specific flags. It also creates a persistent tracker, a file that records the expansion for that country.

**A tracker exists and you want to continue from it.** Run the update command:

```
/employment-legal:expansion-update [country]
```

Should you run the kickoff by mistake, its instructions have Claude point out that a tracker for the country already exists and name this command as the way to update it.

**A tracker exists but you want a fresh start.** Run `expansion-kickoff` and respond to the flag. Claude is directed to offer two paths at that point, updating or starting over, and starting over calls for your confirmation.

**You want the underlying framework or templates.** Look in `international-expansion`, a reference skill. The kickoff file does not contain the tracker schema, the briefing templates, the cross-functional questions or the detailed EOR vs. entity framework, because all four live in the reference skill. For that reason `expansion-kickoff` instructs Claude to load `international-expansion` before any substantive work begins.

Whichever path applies, the plugin's README describes every output as a draft for attorney review, not a legal conclusion.